**Claude Desktop auto-update by operating system**

Claude Desktop auto-update is on by default on macOS and Windows, where the app downloads new versions from Anthropic's update server without anyone asking for them. Linux works differently. New versions of the standard Linux package are delivered through apt, the system package manager. The `disableAutoUpdates` key, which administrators of third-party (3P) deployments use to stop automatic updates, does not affect that route: apt keeps supplying new versions of the standard package whether the key is `true` or not.